**Where the Research Desk workshop keeps its completed code**

Participants in The Research Desk, Anthropic's build-it-yourself workshop for Claude Managed Agents, fill in placeholders marked `TODO(workshop-N)`, where N is the stub's number. Completed copies of every file containing such a placeholder exist for reference. Because these copies mirror the app's own directory layout, a file like `src/lib/sessions.ts` is found under the identical relative path among the finished versions. The place to look in the anthropics/cwc-workshops repository on GitHub is the `research-desk/solutions` folder.